Lucía's web app already stores chart snapshots as strings beginning with `data:image/png;base64,`, ready for the browser. She plans to pass those strings unchanged from her tool function to Claude.

An image block in a Claude Agent SDK custom tool result needs a different shape, with three fields:

- `type` is `"image"`.
- `data` is a string of raw base64-encoded bytes, with no `data:image/...;base64,` prefix.
- `mimeType` is a required string, for example `image/png`, `image/jpeg`, `image/webp`, or `image/gif`.

She must strip the prefix and state the type separately. In this TypeScript handler, `snapshot` is her stored string:

```typescript
return {
  content: [
    {
      type: "image",
      data: snapshot.replace("data:image/png;base64,", ""),
      mimeType: "image/png"
    }
  ]
};
```